**Q: Billing question. When a Claude model declines my fast mode request and server-side fallback hands it to a backup model, am I paying for fast speed on that backup too?**

A: It depends on two conditions. With server-side fallback in the Claude API, the fallback attempt runs and is billed at fast speed when the request sets `speed: "fast"` and you also have fast mode on that fallback model. If either condition is missing, the attempt runs at standard speed. It also runs at standard speed when the fallback model's fast mode rate limit has been reached.

Those rules are the default. A `speed` value on the individual fallback entry overrides them, so an entry with `"standard"` keeps that attempt at standard speed even though the request asked for fast.